**Q: My plan for a Zoom Contact Center app is one draft object for everything, and I'll hook up the event listeners once the agent starts typing. That should be fine, shouldn't it?**

No, the Zoom plugin's "Contact Center App Lifecycle and Context Switching" guide, in Anthropic's knowledge-work-plugins repository, names both choices as failure modes to avoid. One is a "Single shared draft object for all engagements." The other is "Late event subscription after user interaction starts." Agents can switch between active engagements while the app instance may stay alive, so the guide recommends storing drafts by `engagementId` instead of sharing one object. It also places the subscription to engagement context and status change events at step three of its pattern, right after configuring the SDK and querying initial context and status.